Sam tracks model usage for a robotics firm whose developers sign in to a Claude apps gateway, Anthropic's self-hosted gateway. After some laptops updated Claude Code, his dashboard began showing a cloud provider's model name alongside the familiar Anthropic ones.

With Claude apps gateway sign-in, Claude Code sends Anthropic model IDs by default, in the style of `claude-opus-4-8`. There is one exception: for a model that the gateway lists only by the provider's ID, Claude Code sends the provider's ID. On Amazon Bedrock, that form looks like `us.anthropic.claude-opus-4-8`.

The exception applies from Claude Code v2.1.354. Before v2.1.354, Claude Code sent Anthropic IDs on this connection. To explain his dashboard, Sam can check two things: which version each developer runs, and whether the gateway lists any model solely under its provider ID.